**Troubleshooting: "The advisor tool is ZDR eligible, so why did my request fail?"**

**Symptom.** A call to `/v1/messages` with the `advisor` tool (beta) fails on a data retention requirement after Claude Opus 5.6 is chosen as the advisor, the higher-intelligence model that the executor model consults for guidance.

**What the eligibility covers.** The advisor tool is eligible for zero data retention (ZDR). On the tool's side, the advisor model's output comes back inside the API response, and once that response is complete nothing stays stored server-side. These terms apply to `/v1/messages` when the `advisor` tool is in use.

**Cause.** The eligibility comes with an exception: restrictions apply to Covered Models. Claude Opus 5.6 is a Covered Model, and such models need 30-day data retention unless your organization qualifies to use them with ZDR. Placing the model in the advisor role doesn't lift that requirement. When the organization or workspace doesn't meet it, the request fails.

**Fix.**

1. Check whether the advisor model is a Covered Model.
2. If it is, check whether your organization or workspace meets the retention requirement.
3. If you can't meet it for Claude Opus 5.6, switch the advisor to Claude Opus 5.5, which isn't a Covered Model and can advise the same executors.

**What the fix leaves unchanged.** Switching models addresses the Covered Model restriction only. HIPAA status is a separate item, and `/v1/messages` with the `advisor` tool is not HIPAA eligible, despite its ZDR eligibility.